It is mid-afternoon, and Diego, on call for an online furniture shop, notices that a tunnel's credential was pasted into a team chat. He wants to replace it now but fears cutting off traffic that is already flowing, so he is thinking of waiting until midnight.

Waiting is unnecessary for that reason. In the Claude API's Tunnels API, `POST /v1/tunnels/{tunnel_id}/rotate_token` rotates the tunnel's connector token, and the current token is invalidated for new connections only. Established connections are not severed.

That behavior cuts both ways: rotation will not drop a connection that was already opened with the pasted token. Diego also has to give the fresh value to any connector that restarts afterward. The Tunnels API is in research preview, requires the `anthropic-beta: mcp-tunnels-2026-06-22` header, and may change without a deprecation period.